**Q: First computer use project here. I see two tool names, `computer_20251124` and `computer_toolset_20260801`. Which do I send to Claude Sonnet 5.6 on Claude Models on Google Cloud (Anthropic managed)?**

Send `computer_toolset_20260801`. Computer use is available on this Anthropic-operated platform, but Claude Sonnet 5.6 rejects `computer_20251124` there. Claude Opus 5.6, Claude Fable 5.2 and Claude Mythos 5.2 reject it too, and the same replacement applies to them.

For Claude Fable 5.2 and Claude Mythos 5.2 the rejection goes beyond this platform: they refuse `computer_20251124` everywhere except Amazon Bedrock.

Outside those four cases, which computer use tool versions this platform accepts is unconfirmed. If you move to another model, test the tool version before building on it.